Double bookings worry the developer of a veterinary clinic scheduler. The app makes Claude Haiku 5.5 call its booking function, and he suspects that continuing an interrupted answer would demand a second call and reserve two slots.

On the Claude API, forced tool use is set with `tool_choice`. When a request enables Resumable Messages (beta, header `resumption-2026-10-08`), one turn can span several requests, and `tool_choice` applies to the whole turn. The model that paused isn't forced to make another call after the turn resumes.

The scheduler therefore shouldn't expect a fresh `tool_use` block in each response, and the last response might hold none. It never parses or runs an incomplete call. Once `stop_reason` is `tool_use`, it runs the calls from every response of the turn, apart from skipped calls, and sends one `tool_result` per call that it ran in a new `user` message.